Finding out which version of the Claude Managed Agents Kubernetes dispatcher you have takes neither a cluster nor an environment key, because one flag prints it and exits ahead of configuration loading: `cma-dispatcher -version`. For a running instance, the first log line of `serve` shows the identical value. Checking an installation is a separate job, done with your own kubeconfig and reported as one sentence for each failure plus a non-zero exit status. The command for that is `cma-dispatcher preflight`.